Argument autocompletion is one of the features that a Model Context Protocol (MCP) server may offer: the server supplies suggestions for completing arguments. Under protocol version 2026-07-28, a server announces this by including one key in `ServerCapabilities`, the object that lists what it supports. That key is `completions`, and the baseline form carries no settings.

```json
{ "completions": {} }
```